A headless agent has no person on hand to answer a permission prompt. For that situation the Claude Agent SDK can deny the calls that would have prompted, which is the behavior of the `"dontAsk"` permission mode (`permission_mode` in Python, `permissionMode` in TypeScript). The agent can still do work, since the majority of calls matching an allow rule go ahead. The denial is also not absolute, because some of the calls that would have prompted can be approved by an installed mod.